**Q: I connected my Claude account and messaged Claude directly in Slack. Is that on the company's balance? Also, a colleague's DM doesn't work at all. Why might that be?**

In Claude Tag (Team and Enterprise plans), a one-to-one DM from a member who has connected a Claude account runs on that account and bills to that person's seat, so your DM isn't drawing on the organization's usage balance. For your colleague, check the seat type. The DM works only if the person has a seat that includes Claude Code or, on the Enterprise plan, has Cowork access on a **Standard** seat or a usage-based **Chat** seat. An Owner can also turn off DMs for the whole organization.